The `match` object of an Anthropic federation rule states which GitHub Actions runs the rule accepts under Workload Identity Federation (WIF), the exchange of GitHub identity tokens for short-lived Claude API access tokens. The example below combines three fields: `subject_prefix` for the token's `sub` claim, `audience` for its `aud` claim, and `claims` for others such as `repository_owner`. Write it so that it matches only the workflow runs you intend to trust.

```json
"match": {
  "subject_prefix": "repo:your-org/your-repo:ref:refs/heads/main",
  "audience": "https://api.anthropic.com",
  "claims": {
    "repository_owner": "your-org"
  }
}
```